**I've been through `computer_use/tools/` in the computer-use-best-practices repo and can't find the advisor. Where is it implemented?**

It isn't there. The experimental advisor, which lets the executor model consult a more capable model, is the one tool in this claude-quickstarts demo not defined in `computer_use/tools/`. It runs entirely on Anthropic's side and has no client-side `execute()`.

The loop handles the surrounding work. It declares the advisor in the `tools` array and appends an advisor-usage section to the system prompt, covering timing guidance and how to weigh the advice. When advice arrives, the loop renders it in dim text, and it round-trips the result blocks on later turns. Every `cfg.advisor_reminder_interval` turns without an advisor call, it appends a short reminder to a tool result.